An agent might call a tool a second time after the client has ended the first call, so a custom tool such as a deploy step has to be safe to run again. This matters in Claude Managed Agents sessions with async tools, a beta feature, where a client can end calls early at a user's request or when they run too long. Deciding what counts as too long falls to the client, which sets its own time limit for every call that its code answers.